# How much control a request has over thinking

Recent Claude models can reason before they answer, and this reasoning is called thinking. Two request settings on the Claude API shape it. The `thinking` parameter selects a mode, and the effort level sets how hard the model works. Across the Opus and Sonnet lines, control has moved from the first setting to the second.

Claude Sonnet 5 runs adaptive thinking whenever `thinking` is omitted. Its manual `budget_tokens` setting is removed, and `effort` accepts `low`, `medium`, `high`, `xhigh` and `max`. The model also rejects non-default sampling parameters, and on API version `2026-10-21` it rejects any sampling value.

Claude Opus 5 has the same default: leaving `thinking` out is equivalent to `{type: "adaptive"}`. Its effort ladder reaches `max`, and it never returns raw thinking tokens. It accepts `thinking: {type: "disabled"}` only at effort `high` or lower. Combining that setting with `xhigh` or `max` returns a 400.

The 5.5 models diverge from each other. Claude Opus 5.5 cannot disable thinking, so effort, which defaults to `medium`, is the only control. This is one of its four breaking changes from Claude Opus 5. The other three are a 400 for forced `tool_choice`, thinking blocks tied to the model and the conversation, and the `computer_toolset_20260801` requirement for computer use. Claude Sonnet 5.5 returns a 400 for `{type: "disabled"}` but keeps an off switch under another name, valid at effort `high` or below:

```
thinking: {type: "between_tools"}
```

Claude Sonnet 5.6, the current Sonnet, removes that switch. Its thinking cannot be turned off, `between_tools` returns a 400, and its default effort is `medium` where Claude Sonnet 5.5 used `high`. It keeps the Sonnet 5.5 price of $2 input and $10 output per million tokens ($0.10 for cache reads), a 1M context window and 128K max output.